**Client secret helper script: one path per entry**

**Client secret helper script** is the field in the Enterprise Admin Console for Claude Desktop 3P that names the script supplying an MCP server's confidential OAuth client secret. An MCP server entry holds just one path for this script. An organization with both macOS and Windows devices therefore adds one entry for each operating system, each with that system's full path to the script.